Freezing a Padlet board can happen on a schedule or on request. A timed freeze is one kind of scheduled automation, while on-demand freezing and unfreezing take place when the user asks for them. Both are available in conversation with Claude through the Padlet connector, which has `freeze_padlet` and `create_automation` in its tool list.